**Q: I'd really prefer clicking a button to typing curl during an incident. Can I pause an agent from the UI on our self-hosted Claude Managed Agents server?**

You can, under two conditions. The console on your server has to show risk detection, and the agent must be neither archived nor already paused.

If both hold, go to **Agents** and open the agent. Check its ID in the URL so you know that you have the right one. Then click **Pause agent** and confirm.

When the console doesn't show risk detection, use the HTTP route, a POST to `/v1/agents/{agent_id}/pause`. A pause interrupts the agent's running sessions, ends their sandboxes, and refuses new work until you unpause the agent.